The Quick Pick confirmation for `mcp__ide__executeCode` is a VS Code menu that asks the user to select **Execute** or **Cancel** before Claude Code runs Python in the active Jupyter notebook. It is separate from Claude Code's `PreToolUse` hooks. An allowlist entry for `mcp__ide__executeCode` in such a hook lets Claude propose running a cell, and the Quick Pick inside VS Code is what lets the cell actually run.